Expecting a finished letter, an employment counsel at a hotel group answers every question about a departing manager's separation. What he receives is a structured record of parties, facts and desired outcome, and he wonders whether something went wrong.

Nothing failed. The `demand-intake` skill in the litigation-legal plugin, published in Anthropic's claude-for-legal GitHub repository, does not draft the demand letter. Drafting belongs to a different skill, `demand-draft`.

The split is intentional. It lets counsel pause between the two steps for business input, a consult with outside counsel, or insurance tender before any drafting begins. The intake itself can ask whether sending without tendering to the insurer waives coverage. He can use the gap to talk with the business team, then start the draft with:

```
/litigation-legal:demand-draft [slug]
```

Here `[slug]` is the identifier assigned to his saved intake.